A server called `my server` is allowed in Claude Desktop, yet importing it into Claude Code fails because of the space; a period in the name causes the same failure. Claude Code's `claude mcp` naming rule permits nothing beyond letters, numbers, hyphens, and underscores. A server configuration that fails validation, or a block from the organization's MCP policy, can also prevent an import, but the naming rule is the cause you'll most often see reported by `claude mcp add-from-claude-desktop`.